**`"ask"` in `toolPolicy`**

`"ask"` is a `toolPolicy` value in the local Microsoft 365 connector's `managedMcpServers` entry. Set on a write tool, it makes Claude ask the user before every call to that tool, in every mode. Administrators use it to limit the approvals for more than one call that Claude Desktop 20.12914.0 or later offers, and should set it before devices update.

```json
{
  "toolPolicy": {
    "sharepoint_delete_item": "ask"
  }
}
```